Kenji supports a warehouse team that uses his Claude Code plugin to look up stock records. When a lookup fails, the staff see a block of technical text and cannot tell what to do next.

The tool-usage guide in plugin-dev's mcp-integration skill, published by Anthropic, describes how a command should respond when a call to an MCP (Model Context Protocol) tool fails. The command first checks the error type, such as auth, rate limit or validation. It then gives a helpful message and suggests remediation steps. Internal error details are kept away from the user.

```markdown
Steps:
1. Call MCP tool
2. On error:
   - Check error type (auth, rate limit, validation, etc.)
   - Provide helpful error message
   - Suggest remediation steps
   - Don't expose internal error details to user
```

With these steps in Kenji's command, the staff get a next action in place of the technical text.